**Shrinking and encoding page images in memory**

A data journalist has rendered his PDF pages as large images. His workaround is to save each one to disk, resize it in an editor, and encode it separately before sending it to Claude.

The Claude Cookbook recipe "Using Haiku as a sub-agent" handles those steps inside one Python function, `pdf_to_base64_pngs(pdf_path, quality=75, max_size=(1024, 1024))`. For each page's PIL `image`, it runs:

```python
if image.size[0] > max_size[0] or image.size[1] > max_size[1]:
    image.thumbnail(max_size, Image.Resampling.LANCZOS)
image_data = io.BytesIO()
image.save(image_data, format="PNG", optimize=True, quality=quality)
image_data.seek(0)
base64_encoded = base64.b64encode(image_data.getvalue()).decode("utf-8")
base64_encoded_pngs.append(base64_encoded)
```

Only images wider or taller than `max_size` are shrunk. The PNG goes into an `io.BytesIO()` buffer, and the function returns `base64_encoded_pngs`, a list with one string per page. The recipe passes those strings to Claude Haiku 5.5 as images.